File checks are a beta capability of Inference hooks that Anthropic announced on December 4, 2026. They give an organization's endpoint a say over covered file uploads in claude.ai: the endpoint can deny such an upload, and it can do so before Claude stores the file. Anthropic's changelog entry for the release is titled "Inference hooks can now check uploaded files" and lists the account type as Enterprise.